Knowing which server broke, and whether the cause was connection or authentication, is the first step in handling a Model Context Protocol (MCP) failure in Claude Managed Agents (beta). The session supplies both answers in one event. The error type is either `mcp_authentication_failed_error` or `mcp_connection_failed_error`, and the server's name arrives in `mcp_server_name`. A `retry_status` field comes along too, written `retryStatus` in the Java and PHP SDKs and `RetryStatus` in C# and Go. The event that bundles these details is `session.error`.